A consultant has finished a cost search for a client's tax-form extraction pipeline on the Claude API and must choose the number for the top of the report. The selection round, in which the winning model and effort pairing was picked, looks best. The headline should instead come from the pre-registered confirm runs, which are fresh repeats of the winner against criteria fixed in advance.

A selection pass can be the favorable end of a spread. In a measured frontier-hard migration, the winner drew 11 of 20 at selection and then 11, 6 and 11 on confirm. Its cheapest selection pass read -48% versus the old-model baseline, while fresh-run means read -43%, both costed from the eval harness's token ledger. The consultant should lead with the confirm figure and state whether the confirm met its stability clause, which that measured winner failed.